**Vaults endpoints (Claude API beta)**

The Vaults endpoints of the Claude API beta manage vaults, the objects under which credentials are nested. Six operations apply to vaults themselves. Creation and listing go to `/v1/vaults`, whereas retrieval, update, deletion and archiving name one vault through `{vault_id}`.

```
POST   /v1/vaults                      Create a Vault
GET    /v1/vaults                      List Vaults
GET    /v1/vaults/{vault_id}           Retrieve a Vault
POST   /v1/vaults/{vault_id}           Update a Vault
DELETE /v1/vaults/{vault_id}           Delete a Vault
POST   /v1/vaults/{vault_id}/archive   Archive a Vault
```